**MyGeotab MCP: Fleet Data Inside Claude**

MyGeotab MCP is a plugin listed in the Claude marketplace on claude.com. It takes a fleet's live data from MyGeotab and makes it available in Claude. The listing sums this up in a tagline: "Bring your fleet into Claude — analyze, manage, and act."

Much of what the listing describes is oversight. By its account, a user can monitor vehicles and analyze both trips and driver behavior. The same user can keep track of five further areas across the fleet in MyGeotab: safety exceptions, diagnostics, maintenance, EV (electric vehicle) charging and compliance.

The listing also describes action. Once the live data is in Claude, it says, the user can set up zones and rules, acknowledge faults and generate reports, and can do all three without leaving the conversation. A person who has been reviewing diagnostics can therefore acknowledge a fault in the same exchange with Claude.

Two more claims concern how findings reach the user. The listing says the plugin can surface trends in speeding and in utilization, and that it can answer fleet questions in plain language. It presents both as part of an AI workflow, in which the user can, in the listing's words, "turn insight into action."